The "Memory" toggle in the "+" menu of a Claude chat turns memory off for that single chat. It has to be turned off before the first message is sent, and it works both inside and outside a project. A project chat started with "Memory" off doesn't use the project's memory and doesn't add to it.